A $100K liability cap limits little in a SaaS dispute if indemnity for data breach, IP and confidentiality is uncapped, because those are the claims that actually arise. That observation drives step three of the liability procedure in saas-msa-review, a skill in Anthropic's claude-for-legal repository. Claude is directed to list the carveouts above the cap and the claims capped below it, then reach a judgment in this form: "The cap covers [general contract breach]. Data breach, IP indemnity, and confidentiality are carved out and uncapped. For this vendor's risk profile, the capped surface is [meaningful / nominal]."